Organization admins and organization billing members on Claude Platform cannot be removed from workspaces for as long as they hold those organization roles. Each role comes with inherited access to all workspaces: an organization admin automatically receives Workspace Admin access, and a billing member automatically receives Workspace Billing access, which allows viewing workspace billing information.